A company with two Anthropic organizations cannot share one bucket between them for customer-owned storage: once the first organization attaches it, the second is shut out. A similar caution covers a customer-managed key, since its attachment can't be reversed. These rules matter when creating a Claude Platform workspace with Enterprise Frontier Safeguards (EFS), where the admin picks the bucket and, optionally, a key.